**The sidebar of past conversations in the Chat SDK × Claude Managed Agents quickstart must be reading from a database on the app's server, I assume?**

It isn't: the server stores nothing. The sidebar's data source is `src/sessions.ts`, a file in `managed-agents/chat-sdk` (anthropics/claude-quickstarts) that lists, creates and replays Claude Managed Agents sessions. A session is the persistent server-side conversation that Managed Agents keeps, and this app uses one per chat, with the `useChat` conversation ID serving as the session ID. That means the sidebar is the sessions API, and opening an old conversation replays its transcript from the session's event log rather than from any local store.